Over a weekend, a developer put together a first version of an inventory app in Claude Code for his sister's bookshop. He has no time to maintain it, and she does not write code. They want the work so far to carry over into something she can edit by looking at it.

With the Bubble MCP, the beta connection between Claude and Bubble, users can ask Claude to import an app they started in Claude Code and keep building on it visually. Bubble describes itself as a fully visual app builder, where what Claude builds stays visible and editable in the Bubble editor with no code required. The siblings would ask Claude to import the Claude Code app, and the bookshop owner would then continue working on it visually in Bubble.